An IT engineer at a logistics firm is scripting a weekly export of the permission levels defined in the company's Zoom account. Looking up the call that lists them, he sees three similar strings and wonders whether two are typos.

All three are listed on purpose. In the granular scopes reference that comes with the Zoom plugin in Anthropic's knowledge-work-plugins repository (`skills/oauth/references/granular-scopes.md`), every endpoint under Zoom Account > Roles appears with three variants of its OAuth scope: one with no suffix, one ending in `:admin` and one ending in `:master`. For List roles they are:

```
role:read:list_roles
role:read:list_roles:admin
role:read:list_roles:master
```

The same three-way pattern holds for all eight Roles endpoints in that table, from Create a role to Unassign a role, so he can expect it on any role call he adds later.